**Why the Google Cloud client errors without a workspace ID**

The beta SDK client for Claude Models on Google Cloud (Anthropic managed) builds its base URL out of the project, the location and the workspace ID when no URL is given. A call such as a Messages request then raises an error if the workspace ID is missing. Routes under `/v1/organizations/`, `/v1/user_profiles` and `/v1/compliance/` are exempt, since they need no workspace. Through the environment, the error is avoided by providing the ID in `ANTHROPIC_GOOGLE_CLOUD_WORKSPACE_ID` or by setting the base URL in `ANTHROPIC_GOOGLE_CLOUD_BASE_URL`.